A background job makes many routine Claude API calls, and its OpenTelemetry spans crowd out the ones you care about. In the Anthropic Python SDK, give that job a client of its own and switch spans off when you construct it. The argument is `open_telemetry`, and the value is `False`. Only the client built this way is silenced.

```python
from anthropic import Anthropic

client = Anthropic()                            # for the calls you trace
quiet_client = Anthropic(open_telemetry=False)  # for the background job
```